`EnvironmentWorker`, imported from `anthropic.lib.environments` in the Python SDK, runs an always-on self-hosted worker for Claude Managed Agents (beta) that polls the queue continuously. It takes a client, an environment ID, an environment key, and a working directory. The client authenticates with the environment key as `auth_token`.

```python
import asyncio
import os
from anthropic import AsyncAnthropic
from anthropic.lib.environments import EnvironmentWorker


async def main() -> None:
    environment_key = os.environ["ANTHROPIC_ENVIRONMENT_KEY"]
    environment_id = os.environ["ANTHROPIC_ENVIRONMENT_ID"]
    async with AsyncAnthropic(auth_token=environment_key) as client:
        worker = EnvironmentWorker(
            client,
            environment_id=environment_id,
            environment_key=environment_key,
            workdir="/workspace",
        )
        task = asyncio.create_task(worker.run())
        await task


asyncio.run(main())
```